**Two Floors Under One Agreement: Federal Sectoral Law in the dpa-review Skill**

The privacy-legal plugin in Anthropic's claude-for-legal GitHub repository includes a skill called dpa-review, which guides Claude through a review of a Data Processing Agreement (DPA). Before any clause is compared with the team's DPA playbook, the skill has Claude answer a threshold question: does the data flowing through this DPA include any federally regulated category?

The question comes first because of how the skill describes the layers of privacy law. GDPR and state consumer-privacy law supply one floor. Federal sectoral law, meaning federal rules aimed at particular kinds of data or activity, often supplies another floor that a generic DPA playbook does not contain. An agreement can therefore be GDPR-complete and still be GLBA-blind, HIPAA-blind or COPPA-blind.

Four regimes receive detailed treatment in the skill: GLBA, HIPAA, FERPA and COPPA. It then names further federal regimes to check: VPPA for video-viewing records, CPNI for carrier data, DPPA for DMV records, TCPA / Shaken-Stir for calls and SMS, GLBA Reg S-P for broker-dealers, and §5 of the FTC Act for unfair or deceptive practices around sensitive data.

When one of these applies, the skill holds that the federal overlay usually supplies the controlling substantive restriction and is more than an exemption from a state consumer privacy law. Its illustration is a DPA that is "exempt" from CCPA under § 1798.145(e) because it is GLBA-covered. That DPA remains subject to the GLBA restrictions. In the skill's words, "the CCPA exemption moves the governing framework, it doesn't eliminate it."